**Choosing the checkpoint for an incremental sync**

An energy utility's sync job saves the time it ran and next asks only for Claude conversations active since that instant. A reviewer questions whether anything can slip through.

It can. In the Compliance API for Claude Enterprise organizations, local sessions (those on users' machines) become queryable after a short processing delay. If a session's final call was still indexing at the exact checkpoint, that session is dropped silently and permanently. Overlap the windows instead: set `updated_at.gte` a few minutes before the previous run's start time. For a run that started at 10:00:

```bash
curl --fail-with-body -sS -G \
  "https://api.anthropic.com/v1/compliance/apps/sessions/local" \
  -H "x-api-key: $ANTHROPIC_COMPLIANCE_ACCESS_KEY" \
  -H "anthropic-version: 2026-10-21" \
  --data-urlencode "updated_at.gte=2026-07-09T09:55:00Z"
```

Then deduplicate the sessions on `id`, fetch their transcripts again, and deduplicate the messages on `id`.